**What activity type do I look for to find Inference hooks denials?**

*I've handled other Claude Enterprise admin work but I'm new to this feature. My guess was that the circuit breaker activity covers blocked requests.*

That one records something else. Denials appear in the Activity Feed as `inference_hooks_request_denied` compliance activities, and every denial gets recorded this way. Each activity includes the `reference_id` that your AI security server (the service Anthropic calls for a verdict) returned, so that value joins feed entries to the matching records in your system.

The `inference_hooks_circuit_breaker_tripped` activity marks a trip of the circuit breaker, which stops enforcement after sustained webhook failures. While the breaker is tripped, no per-request Inference hooks activities are recorded, so the feed shows only the trip for that window.